**An agent that goes quiet after an upgrade**

Minutes pass with no text on screen, and the closing message describes the final step while leaving out the rest of the job. Teams moving from Claude Fable 5 may see this pattern in long tool-calling turns, particularly with many chained tool calls or a higher effort level. It is consistent with a default of Claude Fable 5.1, which produces fewer user-facing progress updates in such turns than its predecessor.